When a task can reach just one of a Cowork project's folders, the fix is to add the needed folder to the task or to launch it from the project's page. In Claude Desktop with an organization's own model provider, **New** narrows access to one folder and the project's files in three cases: the folder must be added again, a link supplied words of the message, or a link or another app opened New at a project's folder since Claude was started. Access is narrower still if two projects have the same first folder, because the task then gets only the folder and Claude receives no notice.